**User asks a question while the agent is still working. How does it reply?**

*Our Claude Fable 5 agent runs asynchronously for a long time. I figured the only way to answer someone is to end the turn, respond, then start up again.*

Ending the turn isn't required. Give the agent a send-to-user tool, which is a client-side tool that displays a message to the user exactly as written while the turn continues. A direct reply to a question asked mid-loop is one of its intended uses.

The same tool fits other content that must reach the user verbatim during long, asynchronous runs: a deliverable such as a generated code snippet or a drafted message, or a progress update containing specific numbers.